**The limit of `server-side-fallback-2026-06-01`**

`server-side-fallback-2026-06-01` is the earlier-dated of two beta values for the Claude API's server-side `fallbacks` parameter, which hands a refused request to another model. It supports the array form alone. The scalar form, `fallbacks: "default"`, is outside its reach and requires `server-side-fallback-2026-07-01`. A valid pairing for the June value in the Python SDK looks like this:

```python
response = client.beta.messages.create(
    model="claude-fable-5-2",
    max_tokens=16000,
    betas=["server-side-fallback-2026-06-01"],
    fallbacks=[{"model": "claude-opus-4-8"}],
    messages=[{"role": "user", "content": "..."}],
)
```